**Q: `organization_id` is listed as optional for fetching a plugin, so I can always skip it, can't I?**

Not in every case. The `organization_id` query parameter of Get Plugin (`GET /v1/organizations/plugins/{plugin_id}`), in the Plugins API for Claude Enterprise organizations, is optional in general, but there is an exception. A key that has no organization of its own must send `organization_id` on every call. The value is an organization's UUID or its ID prefixed with `org_`, and anything in another form returns a 400.

```
GET /v1/organizations/plugins/{plugin_id}?organization_id={org_id}
```

Check how your key was created. If it doesn't belong to an organization of its own, build the parameter into every Get Plugin request.